**Does a production server need an API key to call Claude?**

A backend service deployed on a server with an identity provider has a better-fitting Claude Platform credential than a key. Developer API keys are reserved for situations that the other two methods can't cover, for example a tool that requires a key. Local work on a developer's own computer uses CLI sign-in. For that server, and for CI jobs too, the method is Workload Identity Federation.